**Will a 500-agent job fit in one run?**

Five hundred agents are within the total that one workflow run may start in Claude Managed Agents (beta), but they won't all work simultaneously. A workflow run, the execution of a program the agent wrote, holds off on new threads while 64 are working and continues as they finish. The API gives no guarantee on that figure. A job needing 1,500 agents is different: the request past 1,000 gets no new agent, and the outcome for the run is `thread_limit_error`.